**Always pick Claude's 1-hour prompt cache because longer is better, yes?**

Not always, since the longer lifetime costs more up front. A 5-minute cache write is billed at 1.25x the model's base input price and saves money after a single read. A 1-hour write is billed at 2x and needs two reads before it saves money. On Claude Sonnet 5.6, with base input at $2 per million tokens, that means $2.50 versus $4 per million tokens written. If follow-up requests arrive within a few minutes, the 5-minute cache breaks even sooner; the 1-hour cache fits reuse that is spread further apart. A cache read has the same duration as the write that preceded it.